**The research task turned out far bigger than I guessed, and I gave its Claude Managed Agents session only a $5 cap. Am I locked into that number?**

No. Because the session was created with a `budget` (the optional hard ceiling on its list cost), you can change that budget later or remove it altogether. The restriction in Claude Managed Agents (beta) concerns adding: a budget can be attached only when the session is created, so a session that started without one can't receive one afterward. When choosing a new figure, remember that `amount` is a string of whole US cents. Your current $5 cap is `"500"`, and a $20 cap would be `"2000"`.